**Node.js for MCPB servers**

Node.js is the strongly recommended language for the local MCP server inside an MCP Bundle (MCPB, `.mcpb`), the single-click extension format for Claude Desktop. There are three reasons. It is included with Claude Desktop on macOS and Windows, so users need no separate runtime. It has the best compatibility and reliability with Claude Desktop. It also has extensive MCP SDK support.